**Reading `programs.efs.status` without overreading it**

`programs.efs.status`, written `Programs.Efs.Status` in the C# and Go SDKs, gives a customer's overall standing in Enterprise Frontier Safeguards (EFS) on Claude Platform. What the approval covers is recorded elsewhere, in `programs.efs.features`. Any feature there can turn `inactive` while the overall value holds at `active`, as in this possible state:

```json
{
  "status": "active",
  "features": {
    "data_retention_exemption": { "status": "active" },
    "cmek": { "status": "inactive" },
    "storage": { "status": "active" },
    "human_review_exemption": { "status": "active" }
  }
}
```